# The shape of the Claude Tag resources in the Anthropic Rust SDK

The Anthropic Rust SDK (anthropic-sdk-rust) groups its Claude Tag organization resources under one beta entry point, `client.beta().organization().claude_tag()`. Every endpoint behind it begins with `/v1/organizations/claude_tag/`. Each method accepts a single params struct named after the operation, such as `BundleCreateParams`, and awaiting the call returns that method's response type.

These resources do not share a uniform set of operations, so it pays to learn which verbs each one has.

Slack workspaces, reached with `slack_workspaces()`, can be read and changed but not added or removed. The accessor offers `retrieve`, `update` and `list`, and it has neither `create` nor `delete`.

Bundles, reached with `bundles()`, add one verb to that set. A program can `create`, `retrieve`, `update` and `list` bundles, but no `delete` method exists for a bundle.

Below each bundle sit five sub-resources, all mapped under `/v1/organizations/claude_tag/bundles/{bundle_id}/`:

| Accessor on `bundles()` | Methods |
| --- | --- |
| `plugins()` | `retrieve`, `update` |
| `repositories()` | `retrieve`, `update` |
| `credentials()` | `create`, `retrieve`, `update`, `list`, `delete` |
| `domains()` | `create`, `retrieve`, `update`, `list`, `delete` |
| `targets()` | `create`, `retrieve`, `list`, `delete` |

The last row is the one most easily misremembered. Targets look like credentials and domains, since all three are collections with individual IDs, yet `targets()` lacks `update` while `credentials()` and `domains()` carry all five operations.